**For our plugin review dashboard, I plan to skip any version whose `components` list is empty, since there's nothing in it to look at. Good shortcut?**

That filter would miss versions you want to see. In the Plugins API for Claude Enterprise, `components` leaves out monitors, LSP servers, workflows, and app settings. The `reach` field, which summarizes how far a version reaches on members' machines and beyond, counts everything the version declares, those four included.

A plugin that declares only a monitor, for instance, can show an empty `components` list and still be `privileged`. An empty list is even compatible with `remote`, if something else the version declares makes it so. Check `reach` on each version whether or not `components` has entries.